An old translation pipeline is being retired at the travel company where Ingrid leads DevOps. Its service account still belongs to the content workspace in the company's Anthropic organization. She wants to look at that one membership and then end it.

Three beta methods in the Anthropic TypeScript SDK act on a single service account's workspace membership. They live under `client.beta.organization.workspaces.serviceAccounts` and use the path /v1/organizations/workspaces/{workspace_id}/service_accounts/{service_account_id}. Each takes the service account ID as its first argument.

```ts
// client: the SDK client; params: the request parameters
const accounts = client.beta.organization.workspaces.serviceAccounts;

await accounts.retrieve(serviceAccountID, { ...params }); // GET
await accounts.update(serviceAccountID, { ...params });   // POST
await accounts.remove(serviceAccountID, { ...params });   // DELETE
```

`retrieve` and `update` return `BetaServiceAccountWorkspaceMember`, and `remove` returns `ServiceAccountRemoveResponse`. Ingrid calls `retrieve` to inspect the membership and `remove` to end it. She would use `update` only to keep the membership with changes.